**New contributor here. When I ran the anthropic-sdk-python tests, something started up on port 4010. What is that, and does it always happen?**

That is the mock server for the test suite. In anthropic-sdk-python, `./scripts/test` runs the suite and starts a Steady mock server on port 4010. It does this by default, with one condition: when `TEST_API_BASE_URL` is set, the script does not start the mock server. The repository's CLAUDE.md lists `./scripts/test` as the entry point for running tests, so seeing Steady on port 4010 is expected whenever `TEST_API_BASE_URL` is unset.